Accuracy and judgment in reviewing documentation and product specifications, access management, and scalability were the qualities that decided one Korean retailer's choice of AI solution. Access management here meant controlling partner access while fully validating the data for each product. Scalability meant room to extend AI services as the implementation grew across departments. Anthropic's case study lists these as the three key strengths of the combination Lotte Homeshopping selected: Claude, deployed through the messaging platform Sendbird.